**Which origins can supply URLs to `web_fetch` in Managed Agents**

A Managed Agents agent can be limited in where its fetchable URLs come from: custom tool results, results of `web_search` and `web_fetch`, or user message text. With nothing configured, all of these origins are permitted, and the response from `POST /v1/agents` (Claude API beta, `anthropic-beta: managed-agents-2026-04-01`) shows null, which should be read as unrestricted. Any configured value comes back as an object. The setting lives on the `web_fetch` entry of the `agent_toolset_20260401` configs and is called `url_sources`.

```json
"url_sources": null
```